Whether a verified olympiad proof also arrives as a PDF depends on one check. If `scripts/check_latex.sh` returns 0, signalling that `pdflatex` is available, the proof is compiled through `scripts/compile_pdf.sh`. Either way, the proof itself is written out in LaTeX. Both scripts serve the final step of Anthropic's math-olympiad skill, the presentation pass that follows verification.